Going from a business term to the physical data beneath it is a task that the Collibra plugin in the Claude marketplace says it supports, in the words "trace business terms back to their underlying physical data." The work is done by Collibra's MCP server, which gives AI assistants tools such as `get_business_term_data` and `get_measure_data`.